IT general controls (ITGCs) are defined in the audit-support skill as controls over the IT environment that support the reliable functioning of application controls and automated processes. The skill, which belongs to the finance plugin in Anthropic's knowledge-work-plugins repository and supports SOX 404 compliance, sorts ITGCs into three groups: access controls, change management and IT operations.